**What a `claude-sonnet-5-5` executor rejects and what it returns**

`claude-sonnet-5-5`, when it is the request's top-level `model` and so the executor for the Claude API's advisor tool (beta), returns a 400 if the advisor is Claude Opus 4.8, Claude Opus 4.7, Claude Opus 4.6, Claude Sonnet 5 or Claude Sonnet 4.6. The advisors that it does accept all answer with `advisor_redacted_result`, the encrypted content type. Their guidance is under `encrypted_content`, so no pairing with this executor gives the developer advice as readable text.